"Coordination" is the header of the third setup question in the launch command of the multi-agent-swarm plugin, a Claude Code slash command that the command-development skill in Anthropic's plugin-dev plugin gives as an example. Claude asks it through the AskUserQuestion tool, and the user chooses among three modes of working together:

```markdown
Question: "How should agents coordinate?"
Header: "Coordination"
Options:
  - Team Leader (One agent coordinates others)
  - Collaborative (Agents coordinate as peers)
  - Autonomous (Independent work, minimal coordination)
```